The Built-in tab of `/plugin` appeared in Claude Code 2.1.333. It lists the built-in plugins by group under plain names, and it shows which ones an organization's settings lock on or off. The same release put an "Example prompts" switch in `/plugin`, which turns off the "Try …" examples, the dim example line of the empty prompt.

```
/plugin
```